**Tracing a verified domain to its identity providers**

To learn where a domain sends single sign-on, join two settings from the Compliance API endpoint GET `/v1/compliance/organizations/{organization_id}/settings`. The domain's entry in `verified_domains` carries the IDs of its IdP (identity provider) connections, ordered by when each was added, in the field `idp_connection_ids`. Match those values against `id` in the `identity_providers` setting, then check `sso_enabled`, because a connection cannot be used while its single sign-on is off. A domain with no routing has an empty list. Both settings go only to API keys not restricted to a single organization.